**Delivering collector settings when the Office agents add-in starts**

An organization can hand the Office agents add-in its custom OpenTelemetry collector settings at startup by answering the add-in's call with JSON from a service it hosts:

```
{
  "otlp_endpoint": "https://otel-collector.your-domain.com",
  "otlp_headers": "Authorization=Bearer <token>"
}
```

Here `otlp_endpoint` gives the collector's base URL and `otlp_headers` gives optional authentication headers. The approach applies to direct provider deployments on Microsoft Office that use Amazon Bedrock, Google Vertex AI, or a gateway, and the hosted service is called a bootstrap endpoint.